**How to study a skill's real use from Compliance API session transcripts**

The author of a skill in a Claude Enterprise organization can learn how it performs by reading session transcripts, which the Compliance API serves for local sessions (users' machines) and remote sessions (the cloud).

1. **Locate the skill.** Remote transcripts include skill content. A local transcript includes it when the client sends it as message content, and nothing separates it from other user text, so search for a distinctive phrase from the skill.
2. **Read the exchange.** User prompts are `text` blocks, and assistant responses are text output only.
3. **Find the generated work.** Content generated for an artifact sits inside tool-call inputs, so look there for it.
4. **Check for cut-off content.** By default, each `tool_use` input and each `text` entry in a `tool_result` stops at 10,000 bytes, in both session types. A long artifact can therefore end early; request the higher limit, up to about 1 MiB each.
5. **Limit the conclusions.** Thinking blocks are absent from every transcript. A local transcript shows what Claude was asked and what it returned, which is different from what occurred on the device. A remote transcript does not include every message that Claude received, and some of its `user` messages are not from a person, so counting them overstates human prompts.
6. **Get cost elsewhere.** Neither kind of transcript carries token usage, cost, or latency. The Claude Enterprise Analytics API provides token usage and cost.